An online furniture shop has thousands of product descriptions to rewrite and wants to submit them to Claude as one bulk job from a Java program. The developer already has `import com.anthropic.models.messages.*;` at the top of the file, yet the compiler cannot find any of the bulk-job classes.

The feature he wants is the Batch API, and in the Anthropic Java SDK its types are one level deeper, in `com.anthropic.models.messages.batches`. A Java wildcard import does not reach into subpackages, which explains the error. The fix is to import the batch types from their own package:

```java
import com.anthropic.models.messages.batches.BatchCreateParams;
import com.anthropic.models.messages.batches.MessageBatch;
import com.anthropic.models.messages.batches.BatchResultsParams;
import com.anthropic.models.messages.batches.MessageBatchIndividualResponse;
```

Ordinary non-beta message types such as `Message` stay in `com.anthropic.models.messages`, so his existing import remains useful beside the new ones.